An application that embeds Anthropic Sandbox Runtime (srt) on Linux and gathers its options from several sources has to consider who can switch off the limit on creating user namespaces. The obvious switch is `allowNestedUserNamespaces`, but it is not the only one. A pair of other settings, turned on together, leaves the limit off in the same way. According to the srt README, anyone allowed to set that pair should be trusted to the same degree as someone allowed to set `allowNestedUserNamespaces`. The pair is `allowAllUnixSockets` plus `enableWeakerNestedSandbox`.